Euromonitor Passport, a market intelligence connector for Claude, includes traceable citations to Passport sources in every response, according to its listing in the Claude marketplace. Users can follow a citation back to the underlying Passport material and validate each figure before they use it. The listing presents this as a key benefit under the phrase "Share with confidence."